**Q: I installed the TestDino plugin for Claude Code and noticed it has an audit skill. When is that supposed to kick in?**

The `testdino-audit` skill, part of the TestDino plugin in the anthropics/claude-plugins-community GitHub repository, has a narrow trigger. It is for use only when the user explicitly asks for a TestDino audit, and only when the target is Playwright automated test code. Both conditions have to hold. When they do, the skill sends the audit through the audit tools exposed by the TestDino MCP server, the server that connects AI coding agents to TestDino test data. Those tools are `get_audit_report` and `submit_audit_report`, or the legacy `test_audit`.